Suppliers with a slipping on-time rate, and SKUs that may need a different primary supplier, are reviewed monthly in Anthropic's StockPilot workshop. Per-warehouse matters come up on Mondays: the top concerns, open purchase orders that have aged beyond their lead time, and SKUs that have stayed below reorder point for over 5 business days. The weekly-report skill in the anthropics/cwc-workshops repository defines these as its Monthly and Weekly cadences.